**Q: Reading the Zoom plugin's Windows AI Companion example, I assumed it calls EnableQuery() and StartMeetingQuery() as soon as the state callbacks fire, with no checks. Is that right?**

No, both calls are guarded. The example, part of the partner-built Zoom plugin in anthropics/knowledge-work-plugins, turns on AI Query (AI Companion's Q&A about meeting content) only when the handler pointer is non-null and `IsForRequest()` returns false. `EnableQuery()` belongs to `IMeetingEnableQueryHandler`, and `StartMeetingQuery()` belongs to `IMeetingStartQueryHandler`.

```cpp
void onQueryStateSupportedButDisabled(
    IMeetingEnableQueryHandler* pHandler) override
{
    if (pHandler && !pHandler->IsForRequest()) {
        pHandler->EnableQuery();
    }
}

void onQueryStateEnabledButNotStarted(
    IMeetingStartQueryHandler* pHandler) override
{
    if (pHandler && !pHandler->IsForRequest()) {
        pHandler->StartMeetingQuery();
    }
}
```

With a null handler, or when `IsForRequest()` is true, these overrides do nothing.